**One of our customers is itself a vendor: they use Claude internally, and they also offer it to their own clients through us on Amazon Bedrock. Does EFS extend down to those clients?**

It doesn't. When your end customer serves Claude to customers of their own, Enterprise Frontier Safeguards (EFS) applies only to that end customer's internal use. EFS is the arrangement that keeps retained prompts and responses in storage the customer controls.

For that reason, this kind of end customer needs two user profiles instead of one. A user profile is how an end customer is identified to Anthropic, and having two lets the internal use that gets EFS be kept apart from the traffic that serves their clients.